Application code that calls Claude through a client SDK needs some way to react to failures, such as the `400` returned for an invalid beta name. The SDK's typed exceptions are available for handling errors from the Claude API. A developer who also wants to understand what a status code means, how an error body is laid out or what a request ID is can find all three explained on the errors page: https://platform.claude.com/docs/en/api/errors.